Fixing the size of a case set first and only later asking how many times to run each case splits one budgeting decision in two. In an eval for a Claude API prompt, writing additional cases and repeating existing ones both reduce noise, which makes them two controls on the same dial. The time to weigh them against each other is while the set is being sized. What gets budgeted then is the product of case count and rep count, written n × R.